A stream can end in a refusal with a truncated tool input even though fallback was requested. On the Claude API's server-side fallback beta, the same moment in a non-streaming request with no schema would lead to a retry on a fallback model, which is itself able to call tools. The streaming caller receives the refusal, possibly with a token for retrying on its own. The cause is an open tool-use block, and client, server and MCP tools all count.